# How to delete a Code Artifact with Anthropic's Compliance API

The Delete Code Artifact endpoint removes an Artifact, meaning a page, site or document made in a Claude product. The deletion is permanent, covers the Artifact and every one of its versions, and cannot be undone.

**1. Confirm the ID.** Because the operation is destructive and irreversible, check that `artifact_id` names the Artifact you mean to remove before sending anything.

**2. Send the request.** The path names the Artifact alone and takes no version ID, since all versions are deleted with it.

```
DELETE /v1/compliance/apps/code/artifacts/{artifact_id}
```

**3. Interpret the status code.** A 200 response tells you that the deletion is initiated and that the Artifact is claimed. It does not say that the content is already gone, because content removal completes asynchronously.

**4. Read the response body.** The endpoint returns an `ArtifactDeleteResponse` object, shown here with a placeholder for the ID:

```json
{
  "type": "code_artifact_deleted",
  "code_artifact_id": "{artifact_id}",
  "id": "{artifact_id}"
}
```

The `type` field is a constant string, `"code_artifact_deleted"`, that confirms deletion. The `code_artifact_id` field holds the ID of the Artifact that was deleted.

**5. Use the current field name.** The `id` field is deprecated, and `code_artifact_id` replaces it. The two always carry the same value, so code that reads `id` can switch to `code_artifact_id` and receive an identical string.